An open-source contributor is adding unattended service login to a Model Context Protocol (MCP) library. Her planning list has grown to many ways a program might prove its identity, and she worries that supporting all of them would bloat the code.

The MCP proposal SEP-1046, created on 2025-07-23, kept this list short on purpose. For the OAuth client credentials flow, which serves machine-to-machine scenarios with no end user present, it defined only two options:

1. JWT Assertions as per RFC 7523 (RECOMMENDED)
2. Client secrets via HTTP Basic authentication (allowed)

The stated reasons were to maximize interoperability and to minimize SDK complexity. Following that design, her library needs those two options only. Because SEP-1046 is a historical record of the accepted design, she should confirm the list against the current MCP specification before she writes the code.